**Giving a colleague access to a Claude Console Workspace**

Access to a Claude Console Workspace comes in two stages. A colleague has to belong to the Console organization first, because Workspace members are chosen from organization members. Once that is done, open the Members page at platform.claude.com/settings/members and pick which Workspace the colleague joins, which member is being added, and what Workspace role they get. The button that begins this process, and also confirms it, is labeled "Add to workspace".